**Lifecycle of a session budget**

A session budget in Claude Managed Agents (beta) begins only at session creation. If a session starts without this spend cap, a later attempt to add one fails with a 400 error. Where a budget was set at creation, it can be changed or removed at any time, and an accepted update resumes the work that the budget paused. A changed cap must be strictly greater than the list cost already consumed, and a workflow run paused by an interrupt stays paused.